Priya leads a platform team and has built a Claude Code plugin that has outgrown its one-line configuration. She wants to see every setting filled in at once so she can compare it with her own file.

The manifest reference in the plugin-structure skill, part of the plugin-dev plugin in anthropics/claude-plugins-official, includes a "Complete Plugin" sample. It is a `plugin.json`, the manifest that describes a plugin, presented as a full configuration with all features. The plugin it describes, "enterprise-devops", is made up.

The sample has eight descriptive fields: `name`, `version`, `description`, `author`, `homepage`, `repository`, `license` and `keywords`. After those come four component path fields, which say where the plugin's parts live: `commands`, `agents`, `hooks` and `mcpServers`. Priya can check her manifest against these twelve keys and add whichever ones apply to her plugin.